**Reaching Amazon Bedrock through a FIPS or VPC endpoint (Claude apps gateway)**

Deployments that reach Amazon Bedrock through a FIPS endpoint or a VPC endpoint can tell the Claude apps gateway which bedrock-runtime address to use. The FIPS address for `us-east-1`, for instance, is `https://bedrock-runtime-fips.us-east-1.amazonaws.com`. In `gateway.yaml`, put the address in the `base_url` field of the `provider: bedrock` entry under `upstreams:`.

```yaml
base_url: https://bedrock-runtime-fips.us-east-1.amazonaws.com
```